# Worked example: evaluating a plugin that builds slides

A Claude Code plugin turns a CSV file into a `.pptx` deck, and its author wants `claude plugin eval` (v2.1.269 or later) to check the result.

**Seeding the workspace.** The run starts empty, so the input file comes from a scaffold script: a Bash script in the case directory that runs before Claude starts and creates fixture files or a git repository. Only `case.yaml` can declare one. That file can stand in for `prompt.md` or accompany it, and it requires `schema_version: "1.1"` and `name`. Fields such as `tags` and `runs` sit at its top level, while run settings such as `timeout_seconds` go under `execution:`.

```yaml
schema_version: "1.1"
name: sales-deck
runs: 3
context:
  scaffold_script: setup.sh
execution:
  timeout_seconds: 900
```

The author passes `--scaffold`, since the script is skipped otherwise, and keeps it short. It has 120 seconds and a minimal environment, and a non-zero exit fails the run. Tools beyond the read-only set need `--allow-tools` too.

**Grading the deck.** An `llm` judge refuses binary files such as `.pptx` and PDF but views PNG, JPEG, GIF, and WebP as images. The prompt therefore also asks for the first slide rendered as `slide1.png`, and `graders/chart.md` points at it:

```markdown
---
type: llm
weight: 3
focus: { source: file, path: slide1.png }
---
The slide shows a labeled chart of monthly sales.
```

A text export of the deck would have worked as well. The grader's name is `chart`, its filename minus `.md`. `type` is the one required key common to every grader, and `weight: 3` makes it count three times as much as a grader at the default of `1`.

`arm` stays unset. Setting `arm: with-only` would exclude this grader from scoring in a two-arm run (plugin versus no-plugin baseline), and `arm: both` forces an otherwise excluded grader into both arms.